**Response-side `model` check**

The response-side `model` check verifies which model served an eval request. It reads `model` from the Claude API response, not from the request, first on a smoke case (a quick trial case) and then as an assertion on every call. The check exists because a provider fallback or a capacity reroute can substitute a different model, and a score served by the wrong model measures nothing.